**Who settles contested questions in MCP and looks after its direction**

When a technical question in the Model Context Protocol (MCP) project is contested or cuts across areas, one group decides it, along with governance matters. The same people keep protocol evolution restrained over the long term, look after the design principles and the roadmap, speak for the project to outsiders, plan succession and keep an eye on community health. They meet every two weeks and also go to Steering Group meetups. All of these duties belong to MCP's Core Maintainers.